Picture four cases in a Claude app eval that all came up empty. In one, Claude declined the request. Another hit an error in the test harness or the serving layer, a third ran out of time, and the last simply got the answer wrong. Scores make these look the same, yet they need different responses from the developer. To keep them apart, the eval runner records a failure class on every attempt that fails.